# Questions and Answers: Summaries, Knowledge Graphs and Policy Rules in the Claude Cookbooks

Three guides in the `capabilities` directory of the GitHub repository anthropics/claude-cookbooks take written material and turn it into another form.

**What does each guide produce?**
"Summarization with Claude" produces summaries and syntheses of information from multiple sources. "Knowledge Graph Construction with Claude" produces a knowledge graph from unstructured text. "Content Policy Enforcement with Claude" produces rules that a program can enforce, starting from a written content policy.

**Which techniques does the summarization guide cover?**
It covers a variety, including multi-shot, domain-based, and chunking methods, along with strategies for handling long-form content and multiple documents. Evaluating summaries is also explored, a job the Capabilities README says can be a balance of art, subjectivity, and the right approach.

**What are the stages of the knowledge graph guide?**
There are four in its end-to-end build: named entity recognition, relation extraction, entity resolution, and multi-hop querying. Structured outputs provide schema-validated extraction.

**How does that guide remove duplicates?**
Deduplication is Claude-driven, which takes the place of string-similarity heuristics.

**Does Claude deliver the verdict in the content policy guide?**
No. Claude has two jobs in that design: compiling the policy's prose into validated JSON rules, and extracting typed fields from each piece of content, both text and images. The verdict comes from a deterministic rule engine, which also leaves a full audit trail.

**What kinds of content does the policy guide cover?**
It covers ad creatives, marketplace listings, and community content.